**What stops a 45-second pause request in browser use?**

Only your own validation does. The Claude API describes input bounds for the browser use tool (`browser_toolset_20260801`) to Claude, yet it does not reject values that fall outside them, so a request above the limit could reach the executor, your application's code that operates the browser. The allowed span for a pause is 0 to 30 seconds, matching the span for holding a key with `hold_key`. It is passed as `duration`, and the member that performs the pause is `wait`.